A turn in Claude Code is one complete response from Claude within a session. It begins when you send a message and it ends when Claude finishes responding, and any number of tool calls can happen between those two points. Stop hooks fire at the end of every turn. A session is made of many turns, while the agentic loop (gather context, act, verify, repeat) describes what goes on inside a single one.